One question sorts every cost change on the Claude API: does the saving come out of output quality? If it does not, as with prompt caching or batch processing, the change belongs at the front of the work and is called a free win. If it does, the change is a tradeoff lever and is held for last. Setting a budget, lowering effort, picking a different model and splitting work across a multi-model architecture all fall on the tradeoff side.